**Q: I'm new to this. If I paste an ad into the marketing-claims-review skill from claude-for-legal, what does it do with the text, and what comes back?**

The marketing-claims-review skill, in the product-legal plugin of Anthropic's claude-for-legal repository, instructs Claude to pull out every claim in the copy and sort each into one of five categories: puffery, factual, comparative, implied or absolute. Each claim that is not puffery then gets a substantiation check, meaning a look at the evidence behind it, along with a suggested fix. The output goes claim by claim, with a call on each one. A suggested revision of the copy is included as well, on the condition that the copy is short enough.